The m5-onboard skill in the cwc-makers plugin, used to flash M5Stack ESP32 boards, gives a fix-once remedy for Linux serial-port permission errors: add the user to the `dialout` group, then log out and back in, because a group change only applies to new sessions.

```bash
sudo usermod -aG dialout $USER
# log out / log back in — group change only takes effect for new sessions
```

Running `sudo python3 scripts/onboard.py ...` works as a one-off. The skill calls group membership strictly better, since pyserial then opens the port cleanly in user mode.